Someone looking for advanced study material on MCP, the Model Context Protocol, can find an 11-lesson course at academy.claude.com, the site of Claude Academy. The outline opens with a group of lessons headed "Core MCP features", continues with a group headed "Transports and communication", and closes with "Assessment and next steps". Claude Academy lists this three-section course under the title "Model Context Protocol: Advanced Topics".